For a gardening advice chatbot, one developer wrote a home-made loop: guess whether the question needs outside information, call a search provider, paste the results into the prompt, and repeat if the answer looks thin. The loop is brittle and tracks sources poorly.

Claude's web search tool in the Messages API replaces that loop. Once the tool is in the request, Claude reads the prompt and determines when a search is needed. The API runs each search and hands Claude the results, and this cycle can happen several times inside one request. When its turn ends, Claude returns a final response with cited sources.

In Python, with the basic tool version:

```python
client = anthropic.Anthropic()

response = client.messages.create(
    model="claude-opus-5-6",
    max_tokens=4096,
    messages=[{"role": "user", "content": "Which tomato diseases are being reported this season?"}],
    tools=[{"type": "web_search_20250305", "name": "web_search"}],
)
```